`switch variant := block.AsAny().(type)` is the type switch used to read Claude's reply in the Claude API Go SDK. A call to `client.Messages.New` returns the reply as blocks in `response.Content` instead of one string, so the code ranges over them. Under `case anthropic.TextBlock:`, the text is available as `variant.Text`.

```go
for _, block := range response.Content {
    switch variant := block.AsAny().(type) {
    case anthropic.TextBlock:
        fmt.Println(variant.Text)
    }
}
```